The Claude Security plugin for Claude Code uses dynamic workflows to orchestrate the agents in its vulnerability scan, and that sets an access requirement. You need a paid plan, Anthropic API access, or a third-party provider such as Amazon Bedrock, Google Cloud's Agent Platform, or Microsoft Foundry. Pro subscribers have one more step: open `/config` in Claude Code and turn dynamic workflows on from the Dynamic workflows row.